More realistic estimates of how long a model's own work will take were the improvement that Anthropic announced on December 21, 2026. The announcement appeared in the changelog on claude.com, and it named two models as having gained the better time estimates: Claude Opus 5.6 and Claude Sonnet 5.6. The estimates in question concern the duration of work done by the model itself.